A developer of a fitness tracking app prompts an agent with "Fix the failing step-counter tests and push your work." The agent tries a branch that the server doesn't permit, and the push is refused.

On self-hosted Claude Managed Agents, the server names the allowed branches to the agent only after it refuses a push. The prompt should therefore say which branch to push to. Suppose the server's settings file contains:

```yaml
git:
  allowed_hostnames:
    - github.com
  allowed_push_refs:
    - refs/heads/agent/
```

The trailing `/` allows every branch under `agent/`. The developer rewrites the prompt as "Fix the failing step-counter tests and push your work to `agent/fix-tests`." The agent now has an allowed destination from the start.